Before viewers watch her company's recorded product demos, Helen wants them to sign up and answer a few questions. She also wants her app to show who registered and to let her change the questions. The demos are in a Zoom Events Video On-Demand (VOD) channel.

The Zoom plugin for Claude in Anthropic's knowledge-work-plugins repository has a granular scopes reference that pairs each endpoint with its OAuth scope, or permission string. For Video On-Demand Registrations it lists:

| Endpoint | Scope |
|---|---|
| List VOD Registration | `zoom_events:read:vod_registrations` |
| VOD channel registration | `zoom_events:write:vod_registration` |
| Get VOD Registration Questions | `zoom_events:read:vod_registration_questions` |
| update VOD channel registration questions | `zoom_events:update:vod_registration_questions` |

Each also appears with an `:admin` variant. Helen's developer should copy the spelling carefully, because the listing scope is plural (`vod_registrations`) while the registering scope is singular (`vod_registration`).